Expedited removal, defined in SEP-2596 (created 2026-04-17), shortens the twelve-month minimum that a Model Context Protocol (MCP) feature must otherwise spend Deprecated. It is available when the feature presents an active security risk: a vulnerability with a published security advisory or documented in-the-wild exploitation for which no in-place mitigation exists. The shortened window MUST still leave at least ninety days between the feature becoming Deprecated and its earliest removal.